Claude in Chrome local sessions, which run on the user's machine, are not captured for the Compliance API (Claude Enterprise only) while HIPAA readiness is enabled for the organization. Capture also doesn't happen while zero data retention (ZDR) is in effect for those sessions. A session that has been captured stays when the user deletes the conversation, or deletes the scheduled shortcut (a saved prompt that runs on a schedule) that started it.